# Specification: write rules for a Claude conversation store

Scope: a service that persists Messages API histories for models with preserved thinking, such as Claude Opus 5.5, Claude Sonnet 5.6, or Claude Fable 5.2. On these models a thinking block (reasoning returned on an earlier turn) is tied to `system`, `tools`, and every message before it. Changing any of those makes the block fail the prefix check, and the request can get a 400 error.

**Rule 1: Add, don't rewrite.** Normal writes go at the end, and assistant turns are stored exactly as the API returned them.

**Rule 2: Turns from other vendors are appended.** When another provider's model handles a turn, record its output at the end as `text` and `tool_use` content. Stored this way, Claude's earlier thinking remains valid.

**Rule 3: Untrusted files have one permitted location.** If the user wouldn't expect Claude to trust a file, it enters the history in a `tool_result` block and nowhere else.

**Rule 4: Redaction also removes later thinking.** The store needs a delete operation for secrets, personal data, and injected text. That operation finds the first place the content appears, removes the content, and removes every thinking block after that point. Claude continues the conversation without that reasoning.

**Rule 5: System messages stay stored.** Messages with `role: "system"` are accepted only by select models, and Claude Opus 4.7 answers them with a 400 error. The store keeps them regardless. The component that chooses the model filters them out of a single request and carries the required instructions or tool changes in that request's top-level system prompt and tools.

**Example for Rule 4.** A secret first appears in message 7 of 20 and is repeated in message 12. Both occurrences go, along with all thinking blocks after message 7.